Catching a compromised or failing AI agent before an operator notices requires taking human reaction time out of recovery. Anthropic's approach is a deployment process that checks agent health on its own, reverts automatically when a check fails, and keeps a history of deployments so that reversion is fast. In the guide "Zero Trust for AI agents," this is named automated rollback with health checks, and it sits at Enterprise, the middle tier between Foundation and Advanced.